**Admin API and Compliance API: subject to the IP allowlist or not?**

They are covered, on one condition. The IP allowlist (beta), which denies covered requests from addresses outside an organization's listed IP ranges, applies to the Admin API and the Compliance API when the call uses a key that covers only that organization. The rule is the same in a Claude Platform organization and in a Claude Enterprise organization. If a script of yours calls either API with such a single-organization key, the public address that the script connects from has to be on the list, or its requests are denied.